The `thinking` argument of `client.messages.create` in the Anthropic Python SDK can remove Claude's up-front reasoning. Claude Sonnet 5.5 takes `between_tools` (at `high` effort or lower), and the loop prints each text block:

```python
client = anthropic.Anthropic()

prompt = "Label as billing, bug, or feature request: the export button crashes."

response = client.messages.create(
    model="claude-sonnet-5-5",
    max_tokens=1024,
    thinking={"type": "between_tools"},
    messages=[{"role": "user", "content": prompt}],
)

for block in response.content:
    if block.type == "text":
        print(block.text)
```

For Claude Haiku 5.5, change two arguments to `model="claude-haiku-5-5"` and `thinking={"type": "disabled"}`, under the same effort limit.